**Decision guide: which key controls artifacts or MCP file handling in Claude Desktop on 3P?**

Administrators of Claude Desktop on 3P (third-party deployments) can find the right managed-configuration key by asking what kind of question they have. All keys below also work with the Admin Console.

*Is the question whether an artifact feature is allowed?* Look in the Capabilities category.

| Decision | Key | Name in the app |
| - | - | - |
| Artifacts | `artifactsEnabled` | Allow Artifacts |
| Live Artifacts | `liveArtifactsEnabled` | Allow Live Artifacts |
| Design | `artifactsDesignEnabled` | Allow Design |
| Slides | `artifactsSlidesEnabled` | Allow Slides |
| Design systems allowed | `artifactsDesignSystemsEnabled` | Allow design systems |
| Design systems setting | `artifactsDesignSystemPlugins` | Design systems |

The last two rows are separate keys with similar names. Note also that the Live Artifacts key begins with `live`, while the others begin with `artifacts`.

*Is the question what an artifact may use?* Stay in Capabilities. Choose `artifactsClaudeEnabled` for "Allow Claude in artifacts", `artifactsConnectorsEnabled` for "Allow artifact connectors", `artifactsDeviceAccessEnabled` for "Allow artifacts to use devices" and `artifactsEmbeddedVideosEnabled` for "Allow embedded videos in artifacts".

*Is the question about files or interactive content with MCP (Model Context Protocol) servers?* Move to the Connectors category. `mcpFileUploadsEnabled` allows file uploads to managed MCP servers, and `mcpFileDownloadsEnabled` allows file downloads from them. `mcpFileMentionsEnabled` lets members add files with @. The setting labeled "Interactive content" is `mcpAppWidgetsEnabled`.

One boundary case is `artifactsConnectorsEnabled`. Its name mentions connectors, but it is filed under Capabilities with the other artifact keys.